Pasting an SSH remote, or an HTTPS address ending in `.git`, into a repository mount does not work in Claude Managed Agents (beta). Both are turned away with an `invalid_request_error`, as is any other nonstandard form. The fix is to reduce the address to scheme, host, owner and repository name, as in `https://github.com/org/frontend`. That pattern, `https://github.com/<owner>/<repo>` with no `.git` suffix, is the requirement for the `url` field of the `github_repository` session resource.